**Zero data retention on a Workspace in the Ruby SDK**

Zero data retention received its own value in the Workspace API types of the Anthropic Ruby SDK on 2026-12-18. Ruby code that handles Workspaces on version 2.23.0, the release that made the addition, will find that value spelled `none`, and the field that holds it is called `safeguards_storage`.